To avoid a separate marking call after adding an eligible end customer, a platform can fold the eligibility mark into profile creation. In the SDK or the CLI, that means choosing the beta version of the user profile create method. Customers getting Enterprise Frontier Safeguards (EFS) and customers getting zero data retention (ZDR) use the same additions, so nothing differs by program. The request has to include `policy_attestations` along with this beta:

```text
platform-efs-attestation-2026-11-05
```